Readability over long, multi-step tasks is a point on which Claude Fable 5.1 differs from earlier models, in the view of a research leader at Jane Street. By his account, prior models became hard to follow the longer they worked, whereas Fable 5.1 remains readable. The observation, quoted in Anthropic's Jane Street case study, comes from Craig Falls, the trading firm's Head of Quantitative Research.